**Q: Our Claude API telemetry destination shows as disabled. Surely that only happens when someone on our side turns it off?**

Not only then. In the Claude API's beta Telemetry Destinations endpoints, the state of a registered OpenTelemetry destination, `BetaTelemetryDestinationState`, is either enabled or disabled and says whether the destination receives deliveries. A caller can set either state, but the API also disables an enabled destination on its own in some cases.

The `reason` of the disabled state says whether a caller or the API disabled the destination and, when the API did, why. Anthropic's OpenTelemetry export guide explains when the API disables a destination.